Before a board retreat, a credit union's head of strategy has to explain why careful, hand-checked procedures that served members for years now seem to slow every new initiative. He needs a clear account of the forces at work.

One such account opens Anthropic's financial services guide to building autonomous AI agents. The guide names three sources of mounting pressure on financial institutions: aging infrastructure that requires costly modernization, digital-native competitors that are capturing market share, and customers who expect real-time, personalized financial experiences. It then makes an argument about manual work. Manual technologies and processes were once hallmarks of prudent risk management, the guide says, but they now create operational bottlenecks that limit growth and innovation. He can present the three pressures and the bottleneck argument to the board as Anthropic's framing of the problem.